A bare computer toolset entry in a Claude Messages API request, `{"type": "computer_toolset_20260801"}`, offers the model all of the toolset's members, because each one is on by default. Zoom is no exception and needs no opt-in. A developer who wants to change whether zoom is offered does so through the per-member overrides in the entry's `configs` object, at the path `configs.zoom.enabled`.